**Q: Just checking: the Zoom Phone API has one endpoint for a single person's voicemails and a separate one for the whole account, right?**

Yes, those are two distinct operations. According to the Zoom Phone endpoint inventory in the Zoom plugin's rest-api skill (anthropics/knowledge-work-plugins), they are:

```
GET /phone/users/{userId}/voice_mails
GET /phone/voice_mails
```

The first, with operation ID `phoneUserVoiceMails`, gets the voicemails of the user named by `{userId}`. The second, `accountVoiceMails`, has no user in its path and gets the account's voicemails. Both use GET, both spell the resource `voice_mails` with an underscore, and both are relative to the base URL `https://api.zoom.us/v2`.